A cost calculator that multiplies every Claude model's base input price by 10% gets cached-token reads right for Claude Opus 4.6 but overstates them for eight models. It doubles the true figure for Claude Opus 5.6, Opus 5.5, Sonnet 5.6, and Sonnet 5.5, where the rate is 5%. It quadruples the figure for Claude Fable 5.2, Mythos 5.2, Fable 5.1, and Mythos 5.1, where the rate is 2.5%. The prompt caching read rate has to be looked up per model.